News breaks of a flaw in a library used to build assistant tools. Ingrid, a security engineer, has to email each tool's author to learn whether her team's laptops are affected.

Her tools are local Model Context Protocol (MCP) servers, and the way to avoid such guesswork is to prefer artifacts with provenance metadata when choosing them. Three kinds count: signed artifacts, build attestations, and SBOMs (software bills of materials). They let her verify who built an artifact and what is inside it, including which MCP SDK and which version of it the server uses. That detail matters when a vulnerability is announced in an SDK.

Given two comparable servers, Ingrid picks the one that ships this metadata. Provenance signals tell her who she is trusting; no check proves what a server will do once it runs.